**Rejecting Okta tokens meant for a different recipient**

An Okta access token names its intended recipient in the `aud` claim. A token minted for another recipient should not be exchangeable for Claude API access through Workload Identity Federation. To have Anthropic turn such tokens away, copy the value set on the Okta authorization server, `https://api.anthropic.com`, into the federation rule. The field that takes it is `audience`, in the rule's `match` block.